Realistic test values depend on who provides them in production and on their typical length, format and tone. The Claude Cookbook's synthetic test data recipe has Claude work through those points for each template variable, after first stating what the template is meant to achieve. For the sample Acme Corporation support bot, in a notebook configured for `claude-sonnet-5-5`, Claude reasoned that the company or a developer would supply `DOCUMENTS`, policy text running to several hundred words. It expected `QUESTION` to come from a human customer, casual and at most a few sentences long. This reasoning appears inside `<planning>` tags.